**One workspace header for plain calls, tool runs and Managed Agents**

An application that mixes ordinary requests with the tool runner or the Managed Agents methods needs its workspace header to appear on all of them. Client-level `extraHeaders` fail at this in the Claude API PHP SDK, since those features substitute their own set. A middleware does cover them:

```php
use Psr\Http\Message\RequestInterface;
use Psr\Http\Message\ResponseInterface;

$workspaceMiddleware = function (RequestInterface $request, callable $next): ResponseInterface {
    if (!$request->hasHeader('anthropic-workspace-id')) {
        $request = $request->withHeader('anthropic-workspace-id', 'wrkspc_...');
    }

    return $next($request);
};

$client = new Client(requestOptions: ['middleware' => [$workspaceMiddleware]]);
```